A developer at a marketing agency built a search tool that fetches employees' old Claude chats and uploaded files through the Compliance API. A lookup for last year's campaign conversation now finds nothing.

Chat, file and project content, which the Compliance API serves for Claude Enterprise data only, lasts as long as the organization's claude.ai retention policy says. A user can also delete it sooner. The organization controls that policy, and once retention removes content the Compliance API can't return it.

The design step is to compare two periods: the content-retention policy and the eDiscovery horizon, meaning how far back the organization may have to produce records. If the policy is the shorter one, export chat and file content before the retention window expires. A scheduled export must run inside the window, since an export attempted after expiry has nothing left to fetch.